Automatically turning a failed plugin creation into a version upload is risky in the Claude Enterprise Plugins API, because the existing plugin with that name may be another person's work. Check first: call `GET /v1/organizations/plugins/{plugin_id}` with the ID from `details.plugin_id` and inspect `created_by` (a `null` means no creator was recorded). Add versions only if this is the intended plugin. Pick a different name if it is not, or if the error supplied no `plugin_id`. The name conflict is reported as `409` with `plugin_name_taken`.